The combined caching pattern in the Claude Messages API splits the work between two mechanisms. An explicit breakpoint caches the system prompt, and automatic caching, set at the top level, covers the conversation:

```json
{
  "model": "claude-opus-5-6",
  "max_tokens": 1024,
  "cache_control": { "type": "ephemeral" },
  "system": [
    {
      "type": "text",
      "text": "You are a helpful assistant.",
      "cache_control": { "type": "ephemeral" }
    }
  ],
  "messages": [{ "role": "user", "content": "What are the key terms?" }]
}
```

The automatic breakpoint uses one of 4 slots. Amazon Bedrock (`bedrock-runtime`) rejects the top-level field with a 400 error.